**Q: As a CTO, I want Anthropic's actual position. What does it say leaders need to do about agents in 2026, and with what tooling?**

Anthropic argued in its December 9, 2025 article "How enterprises are building AI agents in 2026" that the question for leaders "isn't whether to adopt AI agents but how to scale them strategically." In Anthropic's view, this transition requires purpose-built infrastructure, and it named three kinds. The first is models optimized for coding and enterprise workflows. The second is frameworks like the Agent SDK. The third is tools like Claude Code, which Anthropic said help teams move from prototype to production faster.